Planning a company picnic, an events assistant named Keiko asks whether small icons in her team message would help or just look cluttered. The partner-built Slack plugin's `draft-announcement` command (in anthropics/knowledge-work-plugins) has Claude include relevant emoji sparingly, and the stated purpose is to aid scanning. It offers three examples, written as Slack emoji codes:

```
:mega:         for announcements
:calendar:     for dates
:point_right:  for action items
```

In Keiko's case, `:mega:` could mark the opening line, `:calendar:` could sit beside the picnic date, and `:point_right:` could flag the request to sign up. The command's two conditions are relevance and restraint: each emoji should fit what it marks, and there should be few of them. The three codes are given as examples, introduced with "e.g.", not as a required set.